Model switches between Claude Opus 5.6 and Claude Fable 5.2 treat thinking blocks, the reasoning from earlier turns, differently in each direction. From Claude Opus 5.6 to Claude Fable 5.2, the API drops the blocks and raises no error, because Claude Fable 5.2 can't read them. From Claude Fable 5.2 to Claude Opus 5.6, the reasoning is kept. A conversation started on Claude Opus 5.6 that needs its earlier reasoning should be finished on that model.